For the binding requirements of MCP Apps, the Model Context Protocol extension for interactive user interfaces, an implementer should consult the current MCP specification together with its changelog. The original proposal cannot serve that role, because it captures only the accepted design and omits later protocol changes. That frozen historical record is SEP-1865, created 2025-11-21 and marked Final.